**Quick sanity check on timing: request to Claude starts at 10:00:00, response ends 10:02:30. When are my prompt cache keep-alives due?**

The first is due by 10:04:00. The 5-minute cache lifetime is measured from the moment a request starts, so the finish time of 10:02:30 is irrelevant. Send a keep-alive (the previous request re-sent with `max_tokens: 0`) within 4 minutes of that start, repeat every 4 minutes, and stop when the next real turn arrives or the session ends.

A late one cannot recover the entry. After expiry, whichever request comes next, keep-alive included, writes the prefix again and pays the cache write price.